An energy utility's outage-reporting agent has a monitor that watches whether each server is ready. The on-call developer wants that signal to turn red within about ten seconds when the model provider stops accepting the server's credential, but it can take up to a minute.

On a self-hosted Claude Managed Agents server, the readiness probe answers `503` while the inference provider rejects the credential. That is the default, since `health.upstream_affects_readiness` is `true`. The lag comes from `health.check_interval`, which sets how often the credential is checked: `60s` by default, `5s` at the shortest.

```yaml
health:
  check_interval: 10s
  upstream_affects_readiness: true
```

A team that wants the opposite, with a rejected credential no longer causing the `503`, sets `health.upstream_affects_readiness` to `false`.